A freelance developer has reworded the same instruction many times, and the model in her app keeps ignoring it. She wants to know whether other engineers have hit this wall and whether any of them found a model that behaved differently.

Mike Chu, co-founder and engineering lead at Cove, a visual workspace for collaborating with AI, described the same experience. Having worked with many different models, he said, "sometimes you reach a point where no matter how you phrase something, the model just stops listening and feels like it has a mind of its own." His comparison was with one specific model: "With Claude 3.5 Sonnet, it keeps listening and follows instructions more reliably." This is Chu's account from building Cove, whose complex prompt includes many commands for manipulating the workspace, and Cove used Claude 3.5 Sonnet for much of its core reasoning.